A woman planning to open a small bakery asks Claude to draft a first-year plan. She intends to act on it, so she would like to know which parts deserve a harder look. Anthropic's discernment-nudge skill, kept at `skills/discernment-nudge/SKILL.md` in the anthropics/skills GitHub repository, covers this case. A skill is a folder of instructions that Claude loads for a specialized task. This one tells Claude to invoke it before finalizing a substantive answer or draft that the user may act on. If it applies, Claude is to append 2-3 short follow-up questions, each tied to something specific in what it just produced. The questions help the user check key facts, probe the reasoning or assumptions, and notice missing context. The skill allows this at most once per conversation.